A wedding photographer suspects her inbox holds plenty of feedback, but searching for "disappointed" turns up almost nothing. The review-reputation skill in Anthropic's Small Business plugin expects that: customers rarely use the word and write "took forever" or "never again" instead. It searches email in the window with a deliberately wide seed list:

```
refund  cancel  unhappy  issue  problem  disappointed  frustrated  broken
late  slow  wrong  missing  never again  took forever  thank you  lifesaver
recommend  great job
```

Over-inclusion is cheap, the skill reasons, because theme extraction filters the noise, while a narrow keyword list silently loses whole themes. From each matching thread, Claude pulls the subject line and one or two sentences of the customer's own words, enough to quote verbatim later.